**I'd like to keep up with MCP changes in Claude.ai, but I really don't want a flood of notifications. Is there a way to hear only the official news from the anthropics/claude-ai-mcp repository?**

Yes, the repository describes a low-noise, announcements-only option. Open the Discussions area of anthropics/claude-ai-mcp on GitHub and pick the Announcements category. From the list shown there, open any one of the messages, and then click **Subscribe**. It does not matter which message you choose. This repository is the communication hub for MCP (Model Context Protocol) integration in Claude.ai, and the subscription notifies you about things such as protocol changes, breaking changes and security updates.